How long an outage can the agent ride out? An IT team asks this about its backup verification agent, whose restore checks take many minutes. The agent uses async tools on the Claude Messages API, where slow calls get a `"running"` result first, and it follows the sample Python loop based on the tutorial "Build an async tool loop". That loop raises the SDK's default of 2 retries:

```python
client = anthropic.Anthropic(max_retries=10)
```

The 10 retries usually take under a minute, or longer if the API says how long to wait. That is enough for a short overload. The loop ends if the last retry fails too, or if the error is one that the SDK doesn't retry. Its `finally` block then stops the work of each running call and ends the call with a `failed` result in `messages`, so unfinished restore checks get cut off.